"Export data" is the button that individual Claude users click to request a copy of their user information and chat history. It sits under Settings > Privacy and works in two places: the Claude web app and Claude Desktop. The mobile apps are excluded, so neither Claude for iOS nor Claude for Android can run an export.